A film-club organizer has hired a freelancer to build a watch-along page where the host plays a short clip from a browser tab and members both see and hear it. A bare share call says nothing about sound or moving pictures, so the freelancer looks for settings.

In the Zoom Video SDK for Web, `stream.startShareScreen` takes an options object as its second argument. The partner-built Zoom plugin in Anthropic's knowledge-work-plugins repository shows three options. `displaySurface` is `'monitor'`, `'window'` or `'browser'`. Setting `audio: true` shares system or tab audio. Setting `optimizedForSharedVideo: true` optimizes the share for video content.

For the clip, the freelancer uses all three:

```javascript
await stream.startShareScreen(shareCanvas, {
  displaySurface: 'browser',
  audio: true,
  optimizedForSharedVideo: true,
});
```

The `stream` comes from `client.getMediaStream()`, and `shareCanvas` is the element that renders the share preview.